**Fields on every Claude Agent SDK result**

`total_cost_usd`, `usage`, `num_turns` and `session_id` appear on all result subtypes in the Claude Agent SDK, which lets you track cost and resume after errors. Two cases need guards. A session crash can end with no result, or with an `error_during_execution` result whose cost fields may be zeroed and whose `stop_reason` is `null`. In Python, `total_cost_usd`, `usage` and `model_usage` are typed as optional, so test for `None` first.

```python
from claude_agent_sdk import ResultMessage

def print_cost(message: ResultMessage):
    if message.total_cost_usd is not None:
        print(message.total_cost_usd)
```